**My Zoom RTMS `video` handler is running, so I assumed shared slides would come through it too. They're just more video frames, aren't they?**

They aren't. In Zoom RTMS, screen share is separate from regular video and arrives on its own event, `sharescreen`. The message types differ as well: screen share uses msg_type 16, whereas video uses msg_type 15. The RTMS media-types reference of the Zoom plugin for Claude (anthropics/knowledge-work-plugins) stresses this separation and gives screen share its own bitmask value, 4, next to 2 for video. Add a dedicated handler to receive it:

```javascript
RTMSManager.on('sharescreen', ({ buffer, userName, timestamp }) => {
  // buffer = JPG/PNG image or H.264 frame
  saveScreenCapture(buffer);
});
```